**Avoiding repeated items in a regulatory digest**

One regulatory document can arrive through more than one feed, for instance a free one and a paid one. Claude is told to de-duplicate such items and to favor whichever source is richest when producing the enriched output. Each scheduled run also needs a starting point, so the time of the check is saved once the pull finishes and the following run begins there. Both instructions belong to `reg-feed-watcher`, a skill in the regulatory-legal plugin of Anthropic's claude-for-legal repository.